**I keep seeing "AG-UI adapter" mentioned alongside Claude Managed Agents. What does it do, and is there an app that uses it?**

The AG-UI adapter for Claude Managed Agents (beta) maps each chat thread to a managed session, a running agent instance, and streams the replies token by token. You can see it at work in the CopilotKit (AG-UI) quickstart, located at `managed-agents/copilot-kit-ag-ui` in the `anthropics/claude-quickstarts` GitHub repository.

That app is a personal finance assistant inside a CopilotKit chat. Besides the thread-to-session mapping, it uses custom tools to render interactive charts inline in the conversation. CopilotKit draws the chat surface, and the session runs the agent loop server-side and holds the transcript.